**Memo to a product owner: what gets committed before we test Claude API speed changes**

You asked why the report for our Claude API latency work has content before any comparison has run. We are following a measured latency search, which weighs many changes on our eval, and its plan and decision rules are written first so that no rule is picked after its result is seen. Each stage's results also go on record before we read the next stage's. If we alter a rule along the way, you will find the reason next to it.

The report opens with five rules: the wait and its percentile, the quality bar, the cost limit per task, what counts as a difference in seconds, and how ties are broken. Three more items are settled with them: whether tasks are set aside for the final re-run, the total concurrency, and what we do if the current setup fails the quality bar.

You will see the word "noise" often. It is the gap between two side-by-side runs of the current setup. A quality estimate within the noise of the bar gets another pass, and a cost per task within the noise of the limit counts as within it.

One stage, the quick first pass, can drop configurations (combinations of model, effort and thinking) early. The rule on differences in seconds therefore names its subset of tasks in advance, along with how far below the bar a configuration must fall to be dropped, for example the quality noise plus a few points.